Changing `scope` or `subject` on a `gcp_service_account_key` credential of a Claude Tag Bundle means sending the Google Cloud service account's JSON key file again. So does any update that makes the credential match requests it previously did not match. The file cannot be copied from an API response, since it is never returned. In the beta Update Bundle Credential endpoint of the Claude API, it goes in the `key` field of `auth`.